**`poll_status` and `jwks` in the Create Federation Issuer response**

`poll_status` and `jwks` are the two nested objects in the example response of the Claude API's Create Federation Issuer endpoint (`POST /v1/organizations/federation_issuers`), which registers an OIDC issuer for workload identity federation. The first reports Anthropic's polling of the issuer's signing keys and can be null; the second says how those keys are obtained, here by OIDC discovery. This excerpt uses placeholder values:

```json
{
  "jwks": {
    "type": "discovery",
    "ca_cert_pem": "ca_cert_pem",
    "discovery_base": "discovery_base"
  },
  "poll_status": {
    "consecutive_failures": 0,
    "last_fetched_at": "2019-12-27T18:11:19.117Z",
    "next_poll_at": "2019-12-27T18:11:19.117Z"
  }
}
```